**Decision guide: runtime checks in an anthropic-sdk-typescript pull request**

The review instructions in REVIEW.md of the anthropics/anthropic-sdk-typescript repository treat added and missing runtime checks differently. These questions follow its rules.

**1. Does the pull request add a check?** A new runtime check of an API response, including a model's tool input, is reported as Important where the code could go on without it. So is a new runtime type check of input that the caller's types cover, even in a language that doesn't enforce them.

**2. What justification does the author give?** Three arguments don't count: a clearer error for a value that would fail anyway, being more idiomatic, and being more robust.

**3. Is the added check exempt?** Four cases fall outside the rule:
- a null check on an optional value;
- a value that decides a security or permission question;
- a tool runner parsing a model's tool input into the tool's declared type;
- reading into an error body that may not be an object, where that read would otherwise throw, though the fields it reads still pass through as-is.

**4. Is a check absent instead?** A missing runtime check of an API response, a missing runtime type check of input the caller's types cover, and missing client-side validation all go unreported, and the reviewer doesn't suggest one as an idiom or for robustness. Only two exceptions apply here: the security or permission value, and the error-body read, on the same terms as above.

**5. Is it a middleware cast?** A plain cast of a middleware's `ctx.options.body` to its generated type, with no runtime check, is not reported.

**6. Is the concern confined to the application?** What an application can do to its own process, credentials or telemetry is not reported either.